While Anthropic Human Review is on in a Claude Platform workspace, and only then, Anthropic's small team of approved reviewers can access the workspace's data. That team alone reviews what automated safety monitoring finds in prompts and responses. Each view of the data is recorded as an `anthropic_access` event, provided that Access Transparency, Anthropic's record of such views, covers the access.